A head of product has a new hire starting on Monday and nothing written down about what the person should do in the first three months. He wants a schedule with stages, so that the newcomer knows what to focus on early and what comes later.

Onboarding, the work of bringing a new employee into a role, is one of the uses shown for the Human Resources plugin in the Claude marketplace. Its listing offers this example prompt: "Create a 30-60-90 day onboarding plan for a new product manager". A 30-60-90 day plan divides the first three months into stages that end at day 30, day 60 and day 90, which is the staged shape he is after.

He can add the Human Resources plugin with the listing's "Add to Claude" button and ask Claude for the plan in those words.